**Q: Some of our team is on Excel and some on Google Sheets. What tooling does the corporate-legal `/tabular-review` skill use to build each, and will the workbooks differ?**

The two share one workbook structure, which the skill documents in `references/excel-output.md` and `references/gsheets-output.md`. What differs is how Claude builds the file. For Excel, the `/tabular-review` skill in the anthropics/claude-for-legal repository uses Claude in Excel (the Office agent) if it is available and falls back to `openpyxl` otherwise. For Google Sheets, it uses a Sheets MCP if one is available, then the Sheets API via ADC, with CSV import as the fallback. Claude asks which of the two formats the user works in before writing it.